Stopping one running request on a Model Context Protocol (MCP) stdio connection cannot be done by closing a stream, since all requests share the same two-way channel. Specification version 2026-07-28 requires the client to name the request's ID in a `notifications/cancelled` notification. Once a request is cancelled this way, further server messages about it are forbidden (MUST NOT), and ending the work as soon as practical is expected of the server (SHOULD).